**An empty S3 bucket is ready to go. Is that enough for Enterprise Frontier Safeguards to start using it?**

Not yet, because the bucket is one of three things that you create in your own cloud account. Customer-owned storage on Amazon S3 for Enterprise Frontier Safeguards (in beta) also needs an encryption key and roles. The key encrypts the bucket, and the roles are how Anthropic gets access to it. After setup, those roles also give you a trail to follow: whenever Anthropic assumes one of them, your account's logs record the event, and you can find Anthropic's calls in AWS CloudTrail.